**How do we use Covered Models under Legacy ZDR in a customer-facing product?**

There are two routes, since the data retention exemption from the Enterprise Frontier Safeguards (beta) application excludes products for outside users. Both apply to supported Covered Models, the Claude models that require data retention, under Legacy zero data retention.

1. **Accept separate terms.** Anthropic's Verification Portal offers them after approval, once an organization is set to **Customer use**. If your product is a promptable offering (outside users prompt the model and get open-ended responses), only eligible customers may receive this access.
2. **Request the same access without those terms.** Only companies with no promptable offering can do this, through their account team or Anthropic support.

Decide before the organization gets the **Customer use** setting, which you can't undo yourself.